**What comes back right after I submit a batch? I need to know which fields to save in my job table.**

The Message Batches API replies with an object whose `type` is `"message_batch"` and whose `processing_status` is `"in_progress"`. Save the `id`, which you need for polling later. An example response, with its `request_counts` object omitted:

```json
{
  "id": "msgbatch_01HkcTjaV5uDC8jWR4ZsDV8d",
  "type": "message_batch",
  "processing_status": "in_progress",
  "ended_at": null,
  "created_at": "2024-09-24T18:37:24.100435Z",
  "expires_at": "2024-09-25T18:37:24.100435Z",
  "cancel_initiated_at": null,
  "results_url": null
}
```

The `created_at` and `expires_at` timestamps already have values, and here they are 24 hours apart. Three fields start as `null`: `ended_at`, `cancel_initiated_at` and `results_url`, so any columns you create for them must accept empty values.